A piano tuning agency has one Linux server and a developer who is comfortable with containers but has never run Kubernetes. She has begun drafting her own multi-container definition for connecting Claude to the agency's appointment tools, guessing at the structure as she goes.

A reference Docker Compose file exists for MCP tunnels in Claude Enterprise, and the Docker Compose setup path deploys on a Linux host. The file was first published in release 3.0.0 on December 15, 2026, the same release that first published Helm chart 3. That release's images were `tunnel-gateway` `v1.0.0` (the proxy) and `tunnel-client` `v0.4.9` (the tunnel client).

She should verify the release before deploying, using the same step that Helm deployments use. Later on, the image digests in the deployment directory's `.env` file tell her which release is in place.